With a hackathon starting on Friday, a three-person team at a veterinary clinic network has no appetite for spending the first day wiring up an empty project. They want something that already runs and already talks to Claude, so that the weekend goes to their own idea for appointment follow-ups.

Anthropic's Claude Quickstarts fit that need. They are deployable applications built with the Claude API, which means each one is an application a team can put into service and study as a whole. The Quickstarts are hosted on GitHub at https://github.com/anthropics/claude-quickstarts.

The team opens that repository before the event and looks through the applications for the one nearest to their plan. If they later want replicable code samples and implementations, the Claude Cookbook at https://platform.claude.com/cookbook is the place to find them.